Agent Skills are available on Claude Platform on AWS with no change in request shape from the Claude API. The `container.skills` parameter specifies them, whether they are custom Skills or pre-built ones. All of the pre-built Skills, which cover PowerPoint, Excel, Word and PDF, work on the platform without extra setup.